Elena's Claude Code runner, on a machine with locked-down outbound traffic, exits with what looks like a name lookup problem. She is tempted to open DNS.

```text
RegisterRunner failed: getaddrinfo EAI_AGAIN api.anthropic.com
```

Under the runner egress rule, this error means the Claude Code self-hosted runner is registering directly with Anthropic instead of through the self-hosted Agent Proxy. She should leave DNS closed and `HTTPS_PROXY` unset, and proceed in this order:

1. Check that the runner gets the proxy's address.
2. Look for an older `claude`, including one that a wrapper script starts.
3. Update every copy of the proxy, then the runner's Claude Code.
4. Last, check for settings that make it register directly, such as `--no-agent-proxy-session-tokens`, `SELF_HOSTED_RUNNER_NO_AGENT_PROXY_SESSION_TOKENS`, or `SELF_HOSTED_RUNNER_SKIP_AGENT_PROXY_CHECK`.